Keeping a recorded task such as "Submit expense report" for later playback to Claude calls for a container around its individual actions. Anthropic's example stores those actions as a list of `WorkflowStep` objects, each one a single action captured during recording:

```python
steps: list[WorkflowStep] = field(default_factory=list)
```

Beside the list sit `id` and `name`, an optional `description` holding an AI-generated summary, an optional `start_url`, `created_at` (default `0.0`) and `usage_count` (default `0`). Anthropic's May 13, 2026 computer and browser use guide names this Python dataclass `SavedWorkflow`.